A team planning a computer use agent on the Claude API in early 2025 might have asked which tool version offered `triple_click` and `hold_key`. Both were among the command options added on February 24, 2025, together with `wait`, `scroll`, `left_mouse_up` and `left_mouse_down`. Reaching them meant sending the `computer-use-2025-01-24` beta header and using the updated computer use tool, `computer_20250124`.